**Q: New to the Claude Console here. Where do I actually set the region for stored data? I can't find a toggle on my existing workspace.**

The setting is called workspace geo, and it covers where data is stored at rest and where endpoint processing occurs. You set it while creating a new workspace, and it stays fixed afterward. In the Claude Console:

1. Go to `platform.claude.com/settings/workspaces`.
2. Click **Create workspace**, which opens `platform.claude.com/settings/workspaces/new`.
3. Enter a name for the workspace.
4. Confirm the value shown in the **Workspace geo** field.
5. Click **Create workspace**.

The only value currently offered is `"us"`. Workspace geo is not configurable on Claude Platform on AWS or on Claude Models on Google Cloud (Anthropic managed), and on the latter the field doesn't appear in the Console.